Anthropic asks for a request's ID when a developer reports that request. Python code doesn't have to parse headers to find it, since the Anthropic Python SDK copies the `request-id` response header onto the object returned by most methods. The value, something like `req_018EeWyXxfu5pfWkrYcMdjWG`, is read from `_request_id`, as in `message._request_id`. Underscore-prefixed properties, methods and modules in this SDK are private unless documented otherwise, but `_request_id` is a public property.